**An action in the email-agent demo came back as "Action instance not found", but there's nothing in the log file. Isn't every failure recorded?**

Not this kind. In the Actions Specification (v2) of the email-agent demo (anthropics/claude-agent-sdk-demos), the TypeScript method `ActionsManager.executeAction()` has two lookup failures that return early, before the logging step:

```typescript
// unknown instance ID
{ success: false, message: "Action instance not found" }

// the instance's template isn't loaded
{ success: false, message: `Template "${instance.templateId}" not found` }
```

An instance is an agent-created action with its parameters, and a template is the definition that holds the handler. Neither result is written to the execution log in `agent/custom_scripts/.logs/actions`, so the returned `ActionResult` is where you see these two failures.